**Finding the Video SDK key and secret for the Zoom UI Toolkit**

A developer filling in the `.env` file for a Zoom UI Toolkit app needs values for two required variables, `ZOOM_VIDEO_SDK_KEY` (the Video SDK identity for token generation) and `ZOOM_VIDEO_SDK_SECRET` (for server-side token/signature generation). According to the partner-built Zoom plugin in Anthropic's knowledge-work-plugins GitHub repository, one place holds both values. Its UI Toolkit reference directs the developer to Zoom Marketplace, then to the Video SDK app, and finally to App Credentials.